Everyday meeting tasks in a Zoom Windows Meeting SDK app each map to one getter on the meeting service, `IMeetingService`. To manage the waiting room, call `GetMeetingWaitingRoomController()`; to manage participants, call `GetMeetingParticipantsController()`. Recording or raw data access starts at `GetMeetingRecordingController()`. Chat begins with `GetMeetingChatController()` and screen sharing with `GetMeetingShareController()`. Starting or stopping video needs `GetMeetingVideoController()`, and muting or unmuting audio needs `GetMeetingAudioController()`. This mapping appears in the controller list of the Zoom plugin in Anthropic's knowledge-work-plugins repository.